# Wrappers and Meeting Behavior in the Zoom Meeting SDK for Unreal

The Zoom plugin, a partner-built Claude plugin for planning, building and debugging Zoom integrations, lives in Anthropic's `knowledge-work-plugins` repository on GitHub. Among its Meeting SDK materials is a troubleshooting guide titled "Unreal Common Issues", which addresses the Zoom Meeting SDK on Unreal. The guide sorts problems into four areas: wrapper method mismatch, join/start behavior not matching expectations, version mismatch issues, and packaging contradictions. This passage covers the first two.

## Wrapper method mismatch

The guide names two wrappers for the SDK on Unreal, a C++ wrapper and a Blueprint wrapper. When a method does not line up with what a developer expects, the first question is where that method is available: in the C++ wrapper, in the Blueprint wrapper, or in both. The second check concerns Blueprint nodes. Their signatures may have been renamed or modified, and the guide says to validate them.

## Join and start behavior

A different kind of problem appears when joining or starting a meeting does not go as expected. Here the guide looks past the wrapper to the base SDK, and it tells the developer to compare the wrapper docs with the base SDK semantics. It then turns to credentials and roles, asking the developer to verify that the token or signature is valid and that roles are aligned.

Each of these two areas has two checks in the guide. A method mismatch is examined through wrapper availability and Blueprint node signatures, while a join or start problem is examined through a documentation comparison and a check of token, signature and role.